Four `list` permissions in Google Cloud IAM open these collection routes on Claude Models on Google Cloud (Anthropic managed):

- `messageBatches.list`: `GET /v1/messages/batches`
- `models.list`: `GET /v1/models`
- `files.list`: `GET /v1/files`
- `skills.list`: `GET /v1/skills`

The Admin, User, and Viewer predefined roles all hold them. Fetching a single model through `GET /v1/models/{model_id}` uses `models.get` instead, and the same three roles include it.